Every morning, a developer of a veterinary appointment assistant retypes an environment variable to choose which Anthropic settings her tools use. She wants the choice to persist across shells.

Claude Platform's `ant` CLI records it for her. The one-line file `<config_dir>/active_config`, inside the Anthropic configuration directory, holds the name of the active profile (a named configuration file read by the Claude SDK and `ant`). This command writes it:

```bash
ant profile activate staging-profile
```

One other command also writes the file. `ant auth login` does so in two cases: when the login names a profile, or when `active_config` doesn't exist yet. If her active profile changes after a sign-in, that is the explanation, and `ant profile activate <name>` sets it back. A shell with `$ANTHROPIC_PROFILE` set still uses that variable's value, because it resolves ahead of the file.